# A forgotten field that never reaches production

After porting a language-learning app's backend from a scripting language to Rust, a developer is about to write unit tests that check every Claude request for missing fields, because such omissions used to surface only at run time.

With the Anthropic Rust SDK (beta), the compiler does that check. `MessageCreateParams::builder()` exposes one method per request parameter, and code that omits a required parameter does not compile. A complete request looks like this:

```rust
let params = MessageCreateParams::builder()
    .model(Model::ClaudeOpus5_6)
    .max_tokens(1024)
    .messages([MessageParam::user("Give me a Spanish greeting.")])
    .build();
let message = client.messages().create(params).await?;
```

If a refactor drops a required call from this chain, the build fails and the incomplete request is never sent. Breaking changes remain possible in minor SDK releases before version 1.0.